**One token costs next to nothing. Is there a non-billing argument for `max_tokens: 0`?**

*Skeptical senior dev here. I need a reason beyond pennies to touch working Claude API cache-priming code.*

Clarity is that reason. A request with `max_tokens: 1` still asks the model for an answer, just a very short one, so anyone reading it could take it for a real call with a badly chosen limit. With `max_tokens: 0` the intent is unambiguous: the request exists only to write the prompt cache, and it produces no reply. The placeholder user message, which can be any non-whitespace string, is read during prefill and never answered, and the response arrives with `content: []`. You also lose the throwaway token handling and pay for no output tokens, though the usual cache-write charge remains.